Same request, same token: that is the retry rule when an attempt to pick up an earlier Claude response breaks. For example, a client takes the resumption token from a stream's `message_delta` event, sends a Messages API request with it, and loses the connection while the new stream is arriving. The client repeats that request and passes the identical token once more. This behavior belongs to Resumable Messages, which is in beta and applies only to requests that enable it.